**Can I rehearse in our test organization with the production bucket name?**

*I'd try the attach call in a second Anthropic organization, then rebuild the S3 bucket under the same name for the real one.*

Rehearse with a different name. In Enterprise Frontier Safeguards (EFS, beta) customer-owned storage, first use ties four things to that Anthropic organization: the Amazon S3 bucket, its name, its key, and its roles. First use happens when you select the bucket for a workspace and save, when you create a workspace with it, or, in the Admin API, on the first attach request that succeeds. Your rehearsal would tie the name to the test organization. Treat the tie as permanent, and give the real organization its own bucket, name, key, and roles.